**The `always_ask` update went through. How do I verify it, and what if one tool still shows a different policy?**

Read the agent back and look at each per-tool entry in the toolset's `configs` (C#, Go: `Configs`). In Claude Managed Agents on Amazon Bedrock (beta), an entry's policy overrides its toolset's, so one that shows another policy needs a second update with `{"type": "always_ask"}` set on that entry.

Don't send that entry alone. The follow-up is a replacement of the agent's `tools` (C#, Go: `Tools`) just like the first update, so it has to contain everything you want to keep. Entries that disable tools matter most here, because leaving one out can enable its tool.